**Sandbox and idle-time checks before unpausing**

Two pre-unpause checks on a self-hosted Claude Managed Agents server concern sandboxes and files. The sandbox check is to stop each sandbox that you suspect, since one that keeps running can regain Git and gateway access. The file check is to reset the idle time of any session that is past its idle limit, because such a session can lose its `/workspace` files soon after the agent is unpaused.